Permission policies for Claude Managed Agents, which control which agent, MCP and custom tool calls can run, are offered on four platforms: the Claude API, Amazon Bedrock, Claude Platform on AWS, and Claude Models on Google Cloud (Anthropic managed). Availability is beta on all four. Some of the behavior works differently on Amazon Bedrock, including the default policies for toolsets.